Some features in a Claude Enterprise organization may be forced on or forced off in a way that organization settings can't alter. Anthropic sets that state as part of the organization's contract. It is called a platform-level override, and it comes first in the four-level precedence chain for feature access, ahead of organization toggles, custom roles, and members' own settings.